**Is there an endpoint that shows which roles give access to a given connector?**

Yes. The beta Claude API has an endpoint called List Connector RBAC Roles, where RBAC stands for role-based access control. It takes the connector's ID in the path as `connector_id` and lists what each of the organization's RBAC Roles grants for that one Connector:

```
GET /v1/organizations/connectors/{connector_id}/rbac_roles
```

The listing is organized around a single connector, so a call answers the question of how every role in the organization relates to that connector. The endpoint belongs to the beta organization connectors part of the Claude API.